# Worked example: allowing one stdio MCP server by its command

Suppose a Claude Code user wants a single stdio MCP server to be permitted: the filesystem server that `npx` starts. The `allowedMcpServers` setting, which allowlists the MCP servers users can add, expresses this in `settings.json`:

```json
{
  "allowedMcpServers": [
    { "serverCommand": ["npx", "-y", "@modelcontextprotocol/server-filesystem"] }
  ]
}
```

The entry uses `serverCommand`, one of three permitted keys. The alternatives are `serverName`, a string restricted to letters, numbers, hyphens and underscores, and `serverUrl`, a URL pattern with `*` wildcards. An entry can't combine them, since each object carries exactly one key.

Assume this is the only allowlist entry in any settings file and that nothing else restricts these servers. Here is what happens to several of them:

- **A server started with precisely `npx -y @modelcontextprotocol/server-filesystem`** is allowed.
- **The same package started without `-y`** is blocked, because the command and its arguments must match exactly.
- **A plugin's server, or one passed with `--mcp-config`,** is blocked unless it matches the entry. Neither route avoids the check.
- **A `managedMcpServers` entry** is among the servers that skip the allowlist.

Now imagine adding `{ "serverName": "github" }` for a second stdio server. That server would remain blocked: with any `serverCommand` entry in the list, stdio servers must match by command. Remote servers follow a parallel rule and must match a `serverUrl` entry once the list holds at least one.